**Q: I'm new to Claude and just curious: does Anthropic have any set rules for when a government comes asking about its users, or does it make things up case by case?**

Anthropic has policies for handling governmental requests for user information, and the Claude Help Center links to more information about them from its "Law Enforcement Requests" article. The basic rule is that Anthropic PBC discloses account records solely in accordance with its Terms of Service and applicable law.

There is also a defined route for law enforcement. An agent who is authorized to gather evidence in connection with an official investigation may request records by email, and Anthropic asks that the request identify the agency, describe the legal inquiry and carry relevant documentation, for example a subpoena or a warrant.